**An advisor list with two Sonnet models and no Haiku**

Only `claude-sonnet-5-5` and `claude-sonnet-5-6` from the Sonnet family, and no Haiku model, may advise certain Opus executors through the Claude API's beta advisor tool. An executor is the model a request runs on; it calls the advisor named in the tool's `model` for guidance. The rest of this 13-model set is `claude-opus-4-7`, `claude-opus-4-8`, `claude-opus-5`, `claude-opus-5-5`, `claude-opus-5-6`, `claude-fable-5`, `claude-fable-5-1`, `claude-fable-5-2`, `claude-mythos-5`, `claude-mythos-5-1` and `claude-mythos-5-2`. The set governs requests whose top-level `model` is `claude-opus-4-7` or `claude-opus-4-8`, so each of those two can advise itself or the other.